**First running result versus progress update: why they are edited differently**

Both blocks tell Claude that an async tool call on the Claude API is unfinished. The first running result is the call's initial answer, and output doesn't belong in it. A progress update is a late result with `"status": "running"` that carries output. The distinction matters after an application omits one of Claude's responses from `messages`, for instance an empty one or one that `max_tokens` cut off mid tool call. The previous `user` message is then still last, new results must go into it, and one message may hold only one result per call.

| | First running result | Progress update |
| --- | --- | --- |
| New final result | Swap in the new result alone, keeping the job ID | Merge both outputs, use the new `status` |
| New running result | Don't touch it; hold the output | Merge both outputs, use the new `status` |

Merging a final result into a first running result is accepted by the API, yet it is unwise. Leftover wording that the work is still running can prompt Claude to call `wait` and skip reporting the outcome. A progress update has no such problem: phrases like "so far" may remain, because the API tells Claude the `status` of a late result. Skipping the merge, however, discards the update's output.

Held output normally goes out in the call's final result. When it can't wait, the application resends the request and delivers the output as a late result after Claude responds.

If the message has no block for the call at all, the new result is just added. All other blocks stay unchanged, including the answer to a wait call, which records how that wait ended.